Reserving a pooled seat tier for only some organizations in Claude for government relies on one rule: without seats on a tier, an organization can't put people on it. The person doing this must be able to change the billing account's seat allocations. For every organization that shouldn't use the tier, after its people and settings have moved elsewhere, they set the tier to 0 and click **Save** on the tenant admin portal's Seats page.